**Moving a knitting-pattern agent onto new machines**

The owner of a knitting-pattern shop has a chart-checking agent that ran well on an old server. She now wants it on a freshly rented host and also on her Mac for testing, and wonders what must be in place first.

Her agent uses a self-hosted worker for Claude Managed Agents (beta on the Claude API and Claude Platform on AWS, header `managed-agents-2026-04-01`). The worker uses a working directory, `/workspace` in Anthropic's samples, and that directory must exist before the worker starts. On the new host, she creates it and gives write access to the user that the worker runs as.

The Mac needs a different location. Its root volume is read-only, so `mkdir` can't create `/workspace`. She creates `~/workspace` instead and gives the worker the full path printed by `echo ~/workspace`, since the SDK doesn't expand `~`.